**`allowedAdminConsoleOrgUUIDs`**

`allowedAdminConsoleOrgUUIDs` is a key in Claude Code's managed settings, added for third-party (3P) deployments in Claude Desktop v19.28495.1 (2026-12-15). It names an Admin Console organization, and after sign-in the settings of that organization are applied. If the key goes into a new settings file, the file also needs the following line to keep Desktop's policy:

```json
"parentSettingsBehavior": "merge"
```